An engineering director at a mid-sized company wants every team to follow the same steps when an AI agent builds a feature, and she is looking for an example of how another company packaged those steps. Garner Health, a healthcare technology company, offers one. According to Anthropic's August 7, 2026 article "Running auto mode in production," Garner built a standardized software development lifecycle for its entire engineering organization, and that lifecycle runs in Claude Code as a plugin of standardized skills. Evan Magnussen, Garner's platform engineering manager, said the lifecycle "is really only possible because of auto mode." Auto mode is the Claude Code setting in which a classifier evaluates each action and blocks potentially harmful ones instead of asking a person to approve every command.